An automation engineer at a retailer has a two-step job: first make a new package of tools for Claude in Slack, then add a secret to it. He needs to know which value from step one to carry into step two.

With the Claude Tag API (beta, Claude Enterprise plan), creating a bundle returns an object like this:

```json
{
  "type": "bundle",
  "id": "capp_011CZkZjLP1cWxj5EtMmdgbq",
  "display_name": "Support tools",
  "description": "Billing and status lookups for the support team",
  "instructions": null,
  "created_at": "2026-12-20T17:04:11Z",
  "updated_at": "2026-12-20T17:04:11Z"
}
```

The value to keep is `id`. His job should save it, for example as `BUNDLE_ID`, because later requests for that bundle put it in the URL. Adding a credential goes to `/v1/organizations/claude_tag/bundles/$BUNDLE_ID/credentials`, and renaming goes to `/v1/organizations/claude_tag/bundles/$BUNDLE_ID`.